For answering a product question, the `/draft-response` skill in Anthropic's customer-support plugin has the reply lead with the direct answer. It then provides relevant documentation links and offers to connect the customer with the right resource if needed. When the answer isn't known, the skill asks for three things: say so honestly, commit to finding out, and give a timeline.